A gateway that reads a Claude workspace's rate limits and finds no entry for some group would be wrong to treat that group as uncapped. The workspace simply has no override there and falls back to the limits that the organization has for the group. This is how the Rate Limits API reports things when `include_inherited=true` isn't passed: groups without any override are left out of the `data` array of the workspace rate limits endpoint.